This morning, a reviewer for a debate-practice app wrote a reply to an open case and saved it in the team's bucket. The developer has a storage swap scheduled for noon and figures the reply is already taken care of.

The swap should wait. With Enterprise Frontier Safeguards (EFS, in beta), customer-owned storage puts a workspace's files in a bucket in your own cloud account. Safety Cases appear there as `<organization ID>/review-cases/<id>.json`, and your team answers by creating `<organization ID>/review-responses/<case_id>.json`. If the workspace's bucket is changed or removed first, Anthropic might not read that response file.

The safe sequence has three parts: respond to every open Safety Case of the workspace, wait until those cases close, and only then change or remove the bucket. Saving the response covers just the first part, so the noon change depends on the case being closed by then.